Filling in supplier forms on an old desktop program is the job Ingrid wants to automate for her purchasing department. Two questions come up early: how is a line of text entered, and how can the session find out where the pointer sits right now? The computer toolset of the Claude Messages API covers each with its own action. The `type` action types a string of text on the keyboard. Its input, `ComputerTypeInput`, holds that string in the `text` field:

```json
{ "text": "Invoice 2041" }
```

The `cursor_position` action, whose input type is `ComputerCursorPositionInput`, gets the current (x, y) pixel coordinate of the cursor. The two arrive as `ComputerTypeToolUseBlock` with `name: "type"` and `ComputerCursorPositionToolUseBlock` with `name: "cursor_position"`, and both carry `toolset_name: "computer"`.